**Can Claude create or delete my Zoom meetings through the Zoom MCP tools?**

Not through MCP. The Zoom plugin, found in the `partner-built` folder of Anthropic's knowledge-work-plugins GitHub repository, addresses this in the meeting-lifecycle example of its `zoom-mcp` skill. That example says the current Zoom MCP (Model Context Protocol) surface does **not** expose deterministic tools to create, update, list or delete meetings. All four operations are missing, so scheduling a new meeting, changing one, listing what is scheduled and removing one are outside what Zoom MCP offers as deterministic tools. The statement describes the current surface. For those operations, the plugin points Claude to its REST API skill instead.